**Drafted content and advisor-only content in the Rebalance Rationale Memo**

The Rebalance Rationale Memo template in Anthropic's Claude for Financial Advisors plugin separates what Claude may carry over from earlier work from what only the advisor can supply. The Adjustments & Rationale table shows both kinds side by side. Its columns are account, action, security, amount, "What it addresses", and the advisor's rationale, meaning why the adjustment serves the client's interest.

| Field | Where the content comes from | Entry when the advisor has said nothing |
|---|---|---|
| What it addresses | The draft plan's column of the same name | Not dependent on the advisor's statement |
| Advisor's rationale | Only what the advisor stated in the conversation | "— advisor to complete" |
| Why benefits outweigh costs | Only what the advisor stated in the conversation | "— advisor to complete" |
| Alternatives Considered | Only approaches the advisor actually weighed and set aside, with the reason | "— advisor to complete" |
| Advisor name in the header | Only the name as the advisor gave it | The bracket stays for the advisor to fill |

The rule for alternatives is the most explicit. The template offers examples, namely a rebalance funded from new contributions, a partial rebalance to the band edge, and deferring to the next tax year, but these belong in the memo only where the advisor considered one. Its wording is "Never an alternative this draft invented on their behalf."

The plugin's README states the same division in general terms: Claude gathers, organizes, summarizes, compares and presents information, while the advisor exercises judgment, makes the recommendation and gives the advice.